**Where to find the mock cart latency incident in anthropics/cwc-workshops**

A reader looking for an invented example of cart p99 (99th-percentile) latency caused by an N+1 query, where the database is queried once per item instead of once per request, can find one in Anthropic's GitHub repository anthropics/cwc-workshops. The record is titled "INC-2101: cart p99 latency (2026-02-11)" and is stored as `2026-02-11-INC-2101-cart-n-plus-one.md`. No real outage lies behind it, since it concerns a fictional e-commerce stack. It sits among the mock incident records in `memory-seed/incidents`, a folder of the Claude Managed Agents workshop called "Ship Your First Managed Agent".